**We redeployed our client mid-job and lost an in-flight tool run. I can't tell whether it finished. What do I send the agent?**

Send an error result saying that the outcome is unknown. That is the rule for a call you recorded in a Claude Managed Agents session with async tools: send its result when you have it, or report the unknown outcome if the work was lost. In Python:

```python
client.beta.sessions.events.send(session.id, events=[{
    "type": "user.custom_tool_result",
    "custom_tool_use_id": call.id,
    "content": [{"type": "text", "text": "The work was lost; the outcome is unknown."}],
    "is_error": True,
}])
```

Check your own record before starting any call after a restart. An in-memory set of handled event IDs is empty by then, and the session's history also lists calls that were already answered.